**Helping Claude confirm that a cloud task is finished**

When a Claude Code task runs in the cloud, the user can leave the page entirely and return later to review a pull request, so nobody has to be watching while the work happens. Claude therefore benefits from having its own means of checking whether the task succeeded. Automated tests supply that check: failures show Claude which problems to fix, and passing tests indicate a working solution. The step worth considering before delegating work to Claude Code cloud sessions is adding a test suite to the GitHub repository.